**How to cite Claude's DeepResearch Bench II numbers in a report**

1. **Describe the sample.** The benchmark grades research agents on 132 tasks from 22 domains against expert-derived binary rubrics. Anthropic used 50 of them, covering every theme and divided equally between English and Chinese, with one attempt per task and 3 runs per setting on the Claude Messages API with adaptive thinking.

2. **Quote the effort level and the task count beside each score.** The November 3, 2026 means over the 44 tasks that every setting answered and the judge fully graded were:

| Model | Effort | Score |
| --- | --- | --- |
| Claude Fable 5.1 | `high` | 62.5% |
| Claude Fable 5.1 | `medium` | 62.1% |
| Claude Fable 5.1 | `low` | 60.2% |
| Claude Opus 5.5 | `medium` | 59.6% |
| Claude Fable 5.2 (pre-release) | `high` | 57.7% |
| Claude Sonnet 5.5 | `high` | 57.2% |
| Claude Fable 5.2 (pre-release) | `medium` | 55.0% |
| Claude Fable 5.2 (pre-release) | `low` | 54.5% |

3. **Name the judge.** Claude Opus 4.6 graded under the benchmark's rubric protocol. Add the caveat that a judge built by Anthropic may favor the house style.

4. **Keep leaderboard entries out of the table.** The original benchmark uses another judge, and these scores cannot be compared with its leaderboard.

5. **Date any chart separately.** Anthropic's caching and effort charts for this benchmark show runs from October 22, 2026, of Fable 5.1, Opus 5.5, and Sonnet 5.5 at the same effort levels. In the caching chart, those requests are re-priced with every input token at the uncached rate, and the evaluation harness placed the cache breakpoints.